**Blocked sensitivity labels for Claude's Microsoft 365 connector (Enterprise plans)**

Blocked sensitivity labels, found in Organization settings > Data and privacy, shows an Owner or Primary Owner which Microsoft Purview sensitivity labels their organization blocks. On Enterprise plans, those two roles choose the labels. Claude's Microsoft 365 connector then refuses content that carries a blocked label, and also content whose label it can't determine, such as a password-protected file. Affected emails are left out of mail folder lists. Members can still open the content in Microsoft 365.